Rafael edits his agent's instructions for writing property listings, retries whichever prompt he remembers, and overwrites the old results. He can no longer say whether this week's version beats last week's.

The Agent Skills eval workflow gives him a repeatable loop, run in a workspace directory where each pass gets its own folder:

1. Give the eval signals (failed assertions, human feedback and execution transcripts) and the current `SKILL.md` to an LLM and ask it to propose improvements.
2. Review and apply the changes.
3. Rerun all test cases in a new `iteration-<N+1>/` directory.
4. Grade and aggregate the new results.
5. Review with a human, then repeat.

Assertions are verifiable statements about the output, and transcripts are full logs of each run. After `iteration-1/`, Rafael's next pass reruns every test case in `iteration-2/`.